**Hostnames that Managed Agents domain lists refuse**

*Q: Which values are illegal in `allowed_domains` / `blocked_domains`? An IP address just got bounced.*

For the `web_search` and `web_fetch` tools in Claude Managed Agents, these entries produce a 400 `invalid_request_error`:

- IP addresses, in any form
- bare TLDs and registry suffixes, such as `com` or `co.uk`
- single-label names, such as `intranet`
- `localhost`, and hosts ending in `.localhost`, `.local`, `.internal`, `.localdomain` or `.invalid`
- names containing non-ASCII characters

An internationalized domain is still usable if you write it in Punycode, the ASCII form with the `xn--` prefix. The error message names the list and the zero-based index of the bad entry, for example `allowed_domains.0: IP addresses are not supported...`, which tells you which value to change.